# Glossary for a Claude Sonnet 5.6 migration

These terms appear in Messages API requests and responses.

**Prefix check.** When a thinking block is sent back, the API verifies that the system prompt, tools and earlier messages before it are unchanged. On Claude Sonnet 5.6, a failure returns a 400 error by default.

**`drop_block`.** A value of `prefix_mismatch_behavior` (java, php: `prefixMismatchBehavior`; csharp, go: `PrefixMismatchBehavior`) for edits that can't be avoided. It needs the `thinking-binding-controls-2026-08-01` beta header and stays set until the conversation ends. It is a stopgap, because dropped blocks can raise output tokens.

```json
"thinking": {
  "type": "adaptive",
  "block_binding": { "prefix_mismatch_behavior": "drop_block" }
}
```

**`input_transformations`** (java, php: `inputTransformations`; csharp, go: `InputTransformations`). The top-level response array that lists the thinking blocks that the API dropped.

**Strict tool.** A tool marked `strict: true`, with `additionalProperties: false` on all objects in its schema. It is part of replacing forced tool use on Claude Sonnet 5.6. Only a subset of JSON Schema is supported, so schema keywords and response handling need an update. Use it only where needed. The MCP, computer use and browser use toolsets don't take the flag.

**`schema_enforcement_failed`.** A stop reason that Claude Sonnet 5.6 can give in the rare case that a structured output or strict tool call doesn't match its schema. Claude Sonnet 5.5, Sonnet 5, Sonnet 4.6, Sonnet 4.5, Sonnet 4, Haiku 5.5 and Haiku 4.5 never return it. On Amazon Bedrock, an error comes back instead.

**Unfinished tool call.** In a Claude Sonnet 5.6 stream that uses structured outputs or strict tools, a call with no `content_block_stop` event. Neither run it nor send it back. The stream may close with an `error` event.

**Idle timeout.** A client's limit on silence between events. Those same streams deliver larger pieces up to 30 seconds apart, so raise short limits.